**`CLAUDE_CODE_AUTO_MODE_SERVER` in a wrapper's variable list**

`CLAUDE_CODE_AUTO_MODE_SERVER` must be added to a Claude Code self-hosted runner's wrapper script during the auto mode update if that script passes only certain environment variables to Claude Code. Add any connection variables you copied from repository settings to the runner as well, for example `HTTPS_PROXY` or `NODE_EXTRA_CA_CERTS`. The update prepares runners for auto mode's checks moving to the server. Self-hosted environments are in public beta on Team and Enterprise plans.